# Result messages in an Agent SDK conversation

Streaming input is the Agent SDK mode in which one session stays open and receives more than one message. Such a session produces a series of responses, and the application needs to know where each one stops. The marker is the result message: Claude closes every response with one. Its `subtype` field states how the response ended, with values such as `success` or `error_during_execution`.

The two SDK languages place their loops differently around that marker.

**TypeScript.** A single `for await` loop over `query()` covers the whole conversation. It yields the messages of the first response, then those of the second, and so on in order. Results appear inside the loop as messages with `message.type === "result"`. The loop is over only when the async generator supplying the prompt has returned and the final response's result message has been delivered. Because one loop carries many results, you may need to know which user messages a given result answers. Put a `uuid` on every message you send, then read `user_message_uuids` on the result.

**Python.** A `receive_response()` loop on a `ClaudeSDKClient` stops after the next `ResultMessage`, so it reads one response. A conversation with three responses needs three loops. The client carries the conversation's context from each message to the next.

```python
async with ClaudeSDKClient() as client:
    for text in ["What does a message queue do?", "Give one example."]:
        await client.query(text)
        async for message in client.receive_response():
            if isinstance(message, ResultMessage):
                print(message.subtype)
```

Checking `subtype` matters in this Python code, because `receive_response()` on a `ClaudeSDKClient` hands over an error result as an ordinary message and raises nothing. The TypeScript loop differs in one case: when the last response ends in an error result, it yields that result and then throws.